# Worked example: a $200 Linked billing cap over one month

Acme links an app through Linked billing, the beta Claude Platform OAuth feature that bills the app's Claude API requests to Acme's organization. Acme sets the app's spend cap, the most it should bill in a month, to $200 USD. Acme also has a negotiated discount.

**Spend reaches $160.** That is 80 percent of the cap, so Anthropic emails Acme's Admin and Billing members. A second email follows at the cap itself. Had Acme chosen a $0 USD cap, neither message would go out.

**The figures don't match the bill.** The cap's counter adds token costs and web search fees at list prices, ahead of any discount. Acme's counter can therefore hit $200 while its actual bill is still below that.

**Spend crosses $200.** Suppose the counter stands at $199.50 with many requests in flight. The request that passes the line is served, and those already running complete. The month's total can land above $200, and heavier concurrency makes the overshoot bigger.

**Refusals start.** Later requests fail with `linked_organization_spend_limit_reached`.

**Service resumes.** Acme has two routes. It can wait until 00:00 UTC on the first day of the next month, or it can raise or remove the cap. If an Admin raises it to $300, the new value needs about a minute to take effect, so an immediate retry may still be refused.